**Is there a Claude plugin for car shopping? I'm not much of a car person and wouldn't know what filters to set.**

Yes. The Claude marketplace lists a plugin called CarGurus, which carries the tagline "Find, buy, and research cars." It is built around plain-language requests, so you describe what you are looking for in your own words and the plugin helps you find the right car. Both new and used cars are covered. Because broader needs work as search input, such as "great family cars," you can begin without knowing a make or model. The marketplace page for CarGurus has an "Add to Claude" button.